Code execution and file creation, Claude's feature for running code to produce files in a conversation, is enabled by default at the organization level on the Claude Team plan. Its network setting, Allow network egress, starts toggled on with access to package managers only. A Team organization owner can go to Organization settings > Capabilities to disable the feature entirely, or to change or disable its network access.